**We already run our infrastructure through Terraform. How much of a Claude Managed Agents setup can live there too? Just the agent definition?**

Much more than the agent. The official `anthropics/anthropic` provider, which is in beta, includes these Managed Agents resource types:

- Agents and environments: `anthropic_beta_agent` and `anthropic_beta_environment`.
- Vaults and their credentials: `anthropic_beta_vault` and `anthropic_beta_vault_credential`.
- Memory: `anthropic_beta_memory_store` and `anthropic_beta_memory`.
- Deployments: `anthropic_beta_deployment`.
- Skills: `anthropic_skill`.

Watch the last name, because `anthropic_skill` has no `beta` in it. The list isn't exhaustive: the Terraform Registry shows the remaining resource types and the data sources. On the Claude API, these resources need a credential that acts in one workspace. Managed Agents on Amazon Bedrock uses its own separate types.